**Can our company get the model router that picks a Claude model for each chat? We're on Enterprise and mostly use Claude Code.**

The model router is a beta feature for Enterprise plan organizations, so your plan qualifies, but it won't help in Claude Code. It chooses a model and effort level for each chat only in the new unified Claude experience. The separate chat and Cowork products don't have it, and neither does Claude Code.

Being on Enterprise also doesn't guarantee access. Some organizations can't use the router, including those with zero data retention, a HIPAA-ready configuration, or customer-managed encryption keys.